# Worked example: what fallback credit takes off a retry's bill

Every Claude model keeps a separate prompt cache, so a retry on a new model must write the conversation again, and cache writes cost more than reads. Fallback credit, in beta on the Messages API with the `fallback-credit-2026-07-01` header, removes part of that cost when the retry presents the token from the refusal.

**Setup.** A request reads 100,000 tokens from the first model's cache and is refused. The application retries on a fallback model whose input price is $5 USD per million tokens.

**Without the token.** Caching those 100,000 tokens on the fallback model costs $0.625 USD.

**With the token.** The same tokens are billed at the read price, which comes to $0.05 USD in this example, a saving of $0.575 USD. Cache read prices differ by model, so the figure isn't universal.

**How the response records it.** These fields of the retry's `usage` object tell the story:

| Field | Value |
| --- | --- |
| `cache_creation_input_tokens` | `0` |
| `cache_read_input_tokens` | `100000` |
| `fallback_credit` | `{ "status": { "type": "redeemed" } }` |

The `redeemed` status in `usage.fallback_credit` confirms that the credit applied. Tokens that would have been counted as cache creation now appear as cache reads.

**What stays at the usual price.** The credit extends to what the refused request read from the cache and nothing beyond it. The refusal is billed normally, as are the retry's remaining input tokens and its output. Had the refused request read nothing from the cache, there would have been no tokens to reprice.